When large adjustments surface only once management reviews the financial statements, the remedy lies earlier in the month-end close: a better preliminary review process and a team empowered to catch issues sooner. When staff scramble for supporting documents at close, the remedy is keeping documentation up to date all through the month. These two fixes are the ones that the close-management skill in Anthropic's finance plugin gives for the bottlenecks it labels "Management review changes" and "Missing supporting documents".